**The de-fluff pass in eval hill-climbing**

The de-fluff pass is an editing step in the `/claude-api hillclimb` workflow, which improves a Claude-powered app by running a fixed eval, changing something, and running it again. Before a proposed change is applied, the pass cuts three kinds of text from it: platitudes, restatements of default behavior, and advice with no operational content. "Be careful" and "think step by step" are typical cuts. The pass belongs in every round, since fluff builds up one reasonable-sounding sentence at a time.